**Q: I already have a working MCP server. What does it take to turn it into something Claude Desktop users can install with one click?**

You convert it into a desktop extension, the single-click package format (.mcpb) that Claude Desktop uses for local MCP (Model Context Protocol) servers. The conversion has two steps. First, add a `manifest.json` file containing the required metadata to your MCP server's directory. Second, package the server with this command:

```
mcpb pack
```

The MCPB documentation has the detailed instructions. Both steps work from your existing server directory: the manifest describes the server, and the command does the packaging.